A chief operating officer at a construction firm wants a short checklist before Claude reaches all staff, having watched earlier software launches fizzle. Claude Academy's rollout playbook names five principles followed by the organizations that see the fastest, deepest value.

Executive sponsorship must be visible and sustained, which takes more than a kickoff email. First experiences are curated, so users are guided to high-value use cases instead of experimenting blindly. Connectors, which give Claude access to tools such as Google Drive or Slack, are enabled early, because the aha moment comes faster once Claude reaches existing tools. The champion network comes first, giving every team someone who can demo, troubleshoot and evangelize. Finally, governance is defined upfront, with connector approval, skill creation and access policies in place from Day 1.